An airline's rebooking tool shows its Claude API activity as records floating apart from the passenger request that caused them. Engineers on the C# team have been pairing the two by clock time whenever a rebooking runs slowly.

Nesting solves this. With the Anthropic C# SDK, Claude API spans join an application's own OpenTelemetry traces when the SDK is called from inside one of the application's spans. A span is the record of one operation, and the result has three levels: the application's span contains the SDK span, and the SDK span contains the API span.

```csharp
var source = new ActivitySource("MyService");

using (source.StartActivity("rebook_passenger"))
{
    var message = await client.Messages.Create(parameters);
}
```

In this code `client` is an `AnthropicClient` and `parameters` holds the request. The tracer provider must add `"MyService"` with `AddSource`, alongside `com.anthropic.sdk.csharp*`.